Yesterday the install worked on Oliver's laptop. This morning the hobbyist restarted his tunnel, got a new public address, and now Linear refuses to finish authorizing his Claude agent.

In the Linear × Claude Managed Agents quickstart, `src/oauth.ts` builds the redirect URI from the `BASE_URL` setting:

```
${BASE_URL}/oauth/callback
```

It sends this URI on both the authorize redirect and the token exchange. The quickstart's setup guide warns that Linear rejects the exchange unless the URI matches the callback URL registered on the OAuth app character for character. A new ngrok URL breaks that match, so it means two updates. Oliver changes `BASE_URL` in `.env` to the new address, then edits the callback URL on the Linear OAuth app so that it is the same address followed by `/oauth/callback`.